**What an MCP server prompt returns**

An MCP server prompt defines a set of user and assistant messages that clients can use directly. When a client requests the prompt, the server answers with a list of messages, and that list can be sent straight to Claude. The list can be short: a prompt named "format", which rewrites a document in Markdown, returns a single message with the role "user".